A container ID identifies the sandbox that the Claude API's code execution tool used for a request. It is returned as the `id` of the top-level `container` object in the Messages API response. Passing an earlier response's ID back makes the next request run in that same container, which is called container reuse. Leave it out, and the request runs in a new container.